**First thing Claude runs in breakdown-diagnosis (Claude for Manufacturing)?**

Before gathering its inputs, the skill tells Claude to find the plant setup with this command:

```
python3 -I <this skill's folder>/../../shared/scripts/plant_setup.py find
```

Claude runs it from the task's own folder and must never `cd` into the plugin. The placeholder `<this skill's folder>` stands for the location of the breakdown-diagnosis skill. Next, Claude does the `setup_page_first` step, then reads the profile at `profile_path` and any rate at `rates_path`. The skill says to do this per the shared file `../../shared/replies.md`.